An engineering manager has to approve a colleague's proposal by Friday. He wants a direct judgment with specifics, and he wonders what a worst-case review would actually hand him.

"What If the Stress-Tester Built This", a Claude marketplace plugin by Lex from SigmaStudioz, describes such a review in its listing. The listing says the plugin gives a plain-verdict review when asked to have the Stress-Tester take a look, so the manager would make his request in those terms. According to the listing, the review covers:

- the damage in numbers
- the feedback loop that grows that damage
- a circuit breaker with a trip point
- bad-day rules written while calm
- the plain honest check first
- who holds the stop

Those six items match what he needs: the size of the harm, what enlarges it, where it gets cut off, and who can halt it.